**Q: Tried a Claude API message thread on a small FAQ bot with brief prompts. The timings are inconclusive. Did I break something?**

Probably not: "can't tell" is the expected result on short prompts. A message thread lets each call after a conversation's first send only its new messages, so the gain depends on having something heavy to leave out of the upload. A long accumulated prompt, large payloads or a slow uplink are the typical cases. A bot with brief prompts has little to omit.

To rule out a setup problem, look at the bytes of a second request and confirm that the API accepted `thread`. If it did and the prompts are short, an inconclusive timing is what you should expect from this workload.